# Which List Plugins filter fits the question?

Claude Enterprise organizations read their Plugins through the Claude API endpoint List Plugins, `GET /v1/organizations/plugins`. The Plugins API is not offered to Claude Platform (Claude Console) organizations or to those with HIPAA readiness enabled. Several optional query parameters narrow the result.

| You want | Parameter | Value |
|---|---|---|
| Plugins in the organization's plugin marketplaces | `owner_type` | `organization` |
| Plugins in members' personal plugin marketplaces | `owner_type` | `user` |
| Plugins in one member's personal marketplaces | `owner_user_id` | an ID prefixed `user_` |
| Plugins in a single marketplace | `marketplace_id` | an ID prefixed `marketplace_` |
| Plugins created within a time range | `created_at[gt]`, `created_at[gte]`, `created_at[lt]`, `created_at[lte]` | RFC 3339 timestamps |

**A kind of owner, or one person?** Choose `owner_type` when the split between organization marketplaces and personal marketplaces is what matters; those two values are its only options. Choose `owner_user_id` when the question concerns one member. That parameter also takes the ID of a member who has been removed.

**One marketplace?** Use `marketplace_id`, which restricts the list to the Plugins that marketplace holds.

**A period of time?** The four `created_at` bounds can be combined, so a lower bound and an upper bound together describe a window. This request covers March 2026, with `-g` telling curl to leave the brackets alone:

```bash
curl -g 'https://api.anthropic.com/v1/organizations/plugins?created_at[gte]=2026-03-01T00:00:00Z&created_at[lt]=2026-04-01T00:00:00Z' \
    -H 'anthropic-version: 2026-10-21' \
    -H "Authorization: Bearer $ANTHROPIC_API_KEY"
```